**Env var to launch Claude Code in fullscreen? I use both Zsh and PowerShell.**

Use `CLAUDE_CODE_NO_FLICKER`, set before Claude Code starts. It turns on fullscreen rendering, the mode that fixes flicker and scroll jumps by having you scroll inside Claude Code with the mouse or PageUp.

Bash or Zsh:

```bash
CLAUDE_CODE_NO_FLICKER=1 claude
```

PowerShell:

```powershell
$env:CLAUDE_CODE_NO_FLICKER = "1"; claude
```

You can also put it in the `env` block of `~/.claude/settings.json`:

```json
{
  "env": {
    "CLAUDE_CODE_NO_FLICKER": "1"
  }
}
```

The variable is an alternative to running `/tui fullscreen` inside a session. Screen reader mode always renders plain scrolling text, except in attached background sessions.